A data scientist at an online retailer runs two kinds of jobs through one model: quick product tagging and hard pricing analysis. She wants to know which setting to reach for first when tuning Claude Opus 5 for such different work.

Anthropic names effort as the main control for Claude Opus 5. Effort is a setting with ordered levels, and Opus 5 supports the full ladder of five:

- `low`
- `medium`
- `high`
- `xhigh`
- `max`

She can pick a different level for each kind of job. The choice interacts with thinking, which Opus 5 has on by default. Thinking can be turned off only up to `high`, and at `xhigh` or `max` a request containing `thinking: {"type": "disabled"}` fails with a 400 error.